**Onboarding letter: your first week looking after our Claude agents**

Welcome to the operations rotation. Three things will come up early.

Our deployment agent runs on Claude Managed Agents with the permission policy `auto`, which was added on September 10, 2026. A permission policy governs what happens when the agent calls a tool. With `auto`, the server evaluates every agent tool call and every MCP tool call and picks one of three outcomes: it runs the call, it denies the call, or it pauses until one of us approves. When you wonder what happened to a call, find its `agent.tool_use` or `agent.mcp_tool_use` event and read `evaluation`, which sits alongside `evaluated_permission`.

A paused call needs a person, so check your `ant` CLI version. Version 1.32.0, from the same date, added `ant beta:sessions connect`. It attaches your terminal to a Managed Agents session, where you can watch it live, send messages, and allow or deny the calls that are waiting. If you prefer a browser, add `--web`: the CLI then serves the Claude Console's session viewer locally and opens the session there instead.

Colleagues will sometimes ask whether that command shows Claude in Chrome sessions. Those transcripts come from another product, the Compliance API. Its local session endpoints began returning them on September 18, 2026, in beta for Claude Enterprise organizations, under the `product_surface` value `claude_in_chrome`. An existing Compliance Access Key retrieves them, with the `read:compliance_user_data` scope, so send such requests to whoever holds that key.